A quarterly cleanup at a chemicals wholesaler flags a bucket whose name breaks the new naming convention. The proposed fix is to detach it from the internal inventory assistant, delete its entry, and connect a freshly named bucket.

The assistant's workspace runs on Claude Platform on AWS with Enterprise Frontier Safeguards (EFS, in beta), so this isn't a self-service swap. The bucket was saved under **Safety Case and Transcript storage**, the setting for where Anthropic sends Transcripts and Safety Cases, and that setting can't be cleared as long as the workspace is on EFS. Moving to another bucket starts with asking the Anthropic account team.

Deleting the entry is blocked as well. From the time a workspace uses a bucket, the bucket is tied to that organization and its storage destination can't be deleted. The team should regard that tie as permanent.